**Rules S1, S3, and S4: exclusions before comparing**

S1, S3, and S4 are set-aside rules in the Compliance API's daily Security posture check. S1 removes stored attestation activities whose `action` is outside `attested`, `changed`, `renewed`, `cleared`, and `lapsed`, and flags each new `action` value for review once. S3 covers an activity whose control has no response entry: report it as not in the response, never as Passed (`passed`). S4 skips entries with `status` `descriptive`, `not_applicable`, or `not_evaluated`; a run showing `not_evaluated` does not count for that control.